Reversibility separates two domain-related controls in Claude Enterprise. Domain capture is permanent once an organization enables it. The restriction that keeps outside Claude accounts from connecting supported services with verified-domain addresses is independent of domain capture, and an admin may switch it off whenever needed. To enable it, after the organization has verified a domain, an admin with an eligible role scrolls to Connector domain restriction and toggles on "Restrict verified-domain connectors to your enterprise."